# Remote or MCPB: Comparing the Two Shapes of an MCP App

In the terms of Anthropic's `build-mcp-app` skill, part of the `mcp-server-dev` plugin, an MCP app is an ordinary MCP server that additionally serves UI resources: interactive components shown inline in chat. Because the UI is layered on top of the same tools, resources and wire protocol, the skill says a single build works in Claude, in ChatGPT and in any other host implementing the apps surface. What varies between deployments is where the server runs.

| | Remote MCP app | MCPB-packaged MCP app |
|---|---|---|
| Server location | Hosted, over streamable HTTP | Local, inside an MCPB bundle |
| Standing | Most common shape | For widgets that must drive a local application |
| Widget mechanism | Templates served as resources | The same |

In the remote shape, a tool result comes back with a reference to a widget. The host then issues `resources/read` for the template, renders it in an iframe sandbox, and acts as the message broker between the widget and Claude.

MCPB packages a local stdio server with its runtime so that users can install it without Node or Python. The skill's examples for this shape are a file picker that browses the real local disk and a dialog that controls a desktop app. Packaging mechanics belong to the separate `build-mcpb` skill.

For testing in Claude, the skill recommends adding the server as a custom connector in claude.ai, using a Cloudflare tunnel during local development. This route exercises the real iframe sandbox and the real `hostContext`, the information that the host provides to the widget. The documentation it points to is https://claude.com/docs/connectors/building/testing.